**Why listed memories show `"content": null`**

A plain listing of a memory store returns each memory (a text document at a path) with `content` set to `null`, which means the text was left out of the response. Getting the text in the same call is possible, at the cost of pages capped at 20 items. The choice is made with the `view` query parameter of List Memories, a beta Claude API endpoint: `basic` is the default that omits the text, and `full` is the value that includes it.